# Pairing session: an Azure Functions app that cannot exchange its token for Claude API access

Priya's function uses a managed identity and Workload Identity Federation (WIF), which swaps a Microsoft Entra token for an Anthropic access token at `POST /v1/oauth/token`. She asked Tomás to help.

**Priya:** I ran the token sample from the function app. I get a `401` `authentication_error` saying `Authentication failed`, and nothing else.

**Tomás:** That response is opaque, so it won't tell you why. A good exchange returns `200` with an `access_token` beginning `sk-ant-oat01-` and an `expires_in` counted in seconds. Open the authentication history in the Claude Console at `https://platform.claude.com/keys/workload-identity?tab=history` and find the deny reason. After that, decode the Entra token so we can compare its claims with your issuer and rule.

**Priya:** Decoded. `ver` says `2.0`.

**Tomás:** Good. If it said `1.0`, you would need the v1.0 settings. Those tokens put the client ID in `appid` instead of `azp`, and a rule that matches a claim the token lacks never passes. What is in `iss`?

**Priya:** `https://login.microsoftonline.com/<TENANT_ID>/v2.0`, identical to the `issuer_url` I registered.

**Tomás:** It has to be an exact match, so that part is fine. Now compare `aud` with the rule's `audience`.

**Priya:** `aud` is a bare GUID. My rule says `api://` followed by that GUID, because that is the resource value I request the token with.

**Tomás:** There's the mismatch. For v2.0 tokens, `aud` is the client ID of the app registration that represents the Claude API, and the rule's `audience` must equal it exactly. Copy the `aud` value from the decoded token into the rule, then run the sample from the function app again.